# Three Kinds of Asking Again in Claude Managed Agents

"Ask again" can describe three different moves in Claude Managed Agents (beta). They differ in who asks, who answers and which limits apply. A gardening reference assistant that answers one question at a time illustrates all of them.

## The coordinator asks a subagent again

In a multiagent session, a coordinator agent delegates to subagents, and each agent runs in a thread. A thread is a context-isolated event stream with its own conversation history, and its model, system prompt, tools, MCP servers and skills come from that agent's config. Suppose a subagent read a soil guide for one question and its report omitted clay soils. Threads persist, so the coordinator can send that same subagent a follow-up, and the subagent still has its earlier turns.

## The application asks the session again

Application code may test an answer without calling any model. This Python function finds cited quotes that are absent from the guide:

```python
def missing_quotes(quotes, guide_text):
    return [q for q in quotes if q not in guide_text]
```

A word-for-word check like this is acceptable for a one-question agent. If the list is not empty, the application can return the answer to the same session for correction. The limit is a few times at most.

## The agent asks an advisor

An advisor is consulted by the agent in the middle of its turn. One-question agents are steered away from extra passes in which another solver, session or model call checks or redoes an answer, but an advisor is not such a pass. Whether to add one is decided separately.